`active` in `programs.efs.status` isn't enough on its own to keep zero data retention (ZDR) running for an end customer a platform marked as eligible. If the `data_retention_exemption` feature stays `inactive` for more than a few minutes while the status is `active`, the platform should stop ZDR. The mark should remain, because removing it ends the customer's approval for Enterprise Frontier Safeguards (EFS).